Priya runs the developer tooling team at a logistics firm. Her telemetry backend receives several policy-related records per laptop each day, and she wants separate dashboard panels for sessions that began normally, sessions whose policy shifted midway, and sessions that a policy blocked.

Claude Code v2.1.274 or later exports the OpenTelemetry event `claude_code.managed_settings_resolved`, which describes the managed settings (the policy her organization sets) that a session resolved. Its `managed_settings.trigger` attribute makes the split she needs:

- `"startup"` marks the event sent at session start.
- `"change"` means the managed settings, or the state of the policy helper, changed later in the session.
- `"refused"` means a managed settings policy stopped the session.

Priya filters each panel on one value. Her refusal panel has one gap: Claude Code doesn't export the refusal event from an interactive session in a folder the user hasn't trusted.